**The mechanical work queue**

The work queue in step 3 (translate everything) of Anthropic's process for code migrations with Claude Code should be mechanical. A batch script decides what is done by checking whether the translated file exists on disk. It then slices the pending files into batches for the implementer agents, the agents that perform the translation. Because the queue is rebuilt from disk every time, the migration is resumable by construction, according to the July 16, 2026 article.